All right, title, and interest in a Contribution stays reserved to the Contributor, with one exception: the license granted to Anthropic, PBC and to those who receive software distributed by Anthropic. The Contributor's rights to use that same work for any other purpose are left unchanged. These terms are set out in version 2.2 of the Claude for Legal Individual Contributor License Agreement, kept as CLA.md in anthropics/claude-for-legal.